Three things belong in the assumptions a customer reads on a make-to-order quote: which drawing revision the price covers, how the tolerances were read, and any capability flag, worded as a statement of scope. Together they describe what is being offered. The method behind the estimate is left out, since the customer sees prices and the internal cost sheet explains how they were reached. The quote-build skill in Anthropic's Claude for Manufacturing plugin draws this line for its customer-facing document.